**I tried to delete an external key in the Claude API and got a 400 that mentions a workspace policy. What's going on?**

That is the `external_key_in_workspace_policy` error from the Claude API's External Keys endpoints, which has HTTP status 400. It means that your organization's Workspace Policy lists this External Key as an allowed key, and the key can't be deleted for as long as that listing stands. The restriction is wider than deletion: the External Key can't be reconfigured during that time either. The error's `details` object has the type `ExternalKeyInWorkspacePolicyErrorDetails` and carries `error_code: "external_key_in_workspace_policy"`.